# Walkthrough: giving a coordinating agent its first assignment

A release team wants one agent in Claude Managed Agents to take a review request and hand parts of it to other agents. The setup has two halves: defining the agent once, then opening sessions against it.

**Defining the agent.** `agents.create()` insists on only two fields. `name` is a readable label of 1-256 characters, here "Release Coordinator". `model` is either a plain ID such as `claude-opus-5-6` or an object with `id`, `speed`, `effort` and `inference_geo`.

Delegation comes from the optional `multiagent` field, which has this shape:

```
{type: "multiagent_20261001", subagents: {type: "enabled", predefined_agents: [...]}, workflows: {type: "enabled"}}
```

It sets the roster of agents that the coordinator may delegate to. Dynamic workflows are on unless disabled, and the team adds the system-prompt line that runs call for.

**Opening the session.** With the agent's ID stored as `AGENT_ID`, the Python SDK creates the session and delivers the assignment together:

```python
session = client.beta.sessions.create(
    agent=AGENT_ID,
    environment_id=ENVIRONMENT_ID,
    initial_events=[
        {"type": "user.message", "content": [{"type": "text", "text": "Review the auth module."}]},
    ],
)
print(session.status)
```

`content` is a list of content blocks, so even one sentence goes inside a `text` block.

**Confirming the start.** Because `initial_events` has an entry, the agent loop begins during this call and the session is created in `running`. It has no earlier `idle` phase. The team's dashboard reads `status` from the create response to show that the coordinator is working. A listener waiting for `idle -> running` as its cue would never fire.